Every Monday, a greeting-card startup runs fifty sample prompts through several models and has its writers rank the verses. The harness is written with OpenAI's official client library. The engineer who maintains it wants Claude in the lineup, has no time for a second integration, and wonders whether a shortcut would stop working next quarter.

OpenAI SDK compatibility suits this job. It is a compatibility layer that accepts calls from an official OpenAI SDK, so Anthropic models can be evaluated after a few code changes. Its status on the Claude API platform is stable, and Anthropic intends it to stay fully functional without breaking changes. The reliability and effectiveness of the native Claude API remain Anthropic's priority, though, and the layer is meant mainly for testing and comparison rather than production use in most cases.